**Worked example: creating meetings and processing a recording event**

Suppose a developer wants to automate meeting operations across a company's Zoom account and run a long job whenever a recording event arrives. The partner-built Zoom plugin in Anthropic's knowledge-work-plugins repository has a use-case guide for this situation, "Server-to-Server OAuth With Webhooks," which it describes as a common enterprise pattern. The guide takes up frequent forum questions: whether Server-to-Server (S2S) OAuth can be used with webhooks, how webhook requests are validated, and how meeting, user and report operations can be automated across the account.

Following the guide's architecture, the developer's backend begins by requesting an S2S access token, and it repeats that request periodically. It then calls Zoom REST API endpoints to create or update resources, in this case meetings.

Later the direction reverses. Zoom calls the developer's webhook endpoint, the address that receives pushed event notifications, with a recording event. Meeting and webinar events reach the endpoint the same way.

Now the handler has a choice about the long job. It could run the job first and answer Zoom afterward, but the guide rules that out: responding `200` quickly and doing heavy processing asynchronously is one of its hard requirements. So the handler verifies that the request is authentic, enqueues the job as asynchronous work, and returns `200` without waiting for the job to finish.